Priya runs marketing for a commercial roofing supplier. Her sales team closed several large deals last quarter, and the owner wants to know which campaigns produced them. The ad numbers sit in one place, the website analytics in another, and the deals in the customer relationship management system, or CRM.

Windsor.ai for CRM & Pipeline, a plugin listed in the Claude marketplace, addresses this question. It lets a user connect their CRM, their ad accounts and Google Analytics 4 from Claude, with Windsor.ai carrying the connections. Because the ad data, the analytics data and the deal records are all reachable from Claude, Priya can see which campaigns her deals came from. The plugin's marketplace listing has an "Add to Claude" link for adding it.